**Q: Can I still cap reasoning myself with manual extended thinking on Claude Haiku 5.5, the way our older integration does?**

You can't. Manual extended thinking, the mode in which a request sets `budget_tokens`, returns an error on Claude Haiku 5.5. This is a breaking change from Claude Haiku 4.5, so a request copied over with `budget_tokens` still in it will fail.

Replace `budget_tokens` with adaptive thinking, in which Claude Haiku 5.5 determines when and how much to think. Adaptive thinking is on by default for this model. If you used the budget to keep responses quick or inexpensive, the `effort` parameter now serves that aim by trading response quality against speed and cost. Thinking tokens also count toward `max_tokens`, so check that limit when you make the change.